**Where the safety results for Claude Mythos 5.1 and Claude Fable 5.1 are published**

Safety evaluations and deployment decisions for Claude Mythos 5.1 appear alongside those for Claude Fable 5.1 in a single publication. An organization applying for Claude Mythos 5.1 access through a verification program, such as the Cyber Verification Program, and a team building on Claude Fable 5.1 therefore end up reading the same material. Anthropic calls that publication a system card, and the joint one covering both models is hosted at https://www.anthropic.com/claude-fable-5-1-mythos-5-1-system-card.